Every morning, someone on a theater box-office team copies a fresh Idira token into a file so their Python seating-question assistant can reach Claude, and later that day the token has expired.

spiffe-helper removes the chore. In the file-based setup for Idira Secure Workload Access (SWA) with Workload Identity Federation, it gets a JWT-SVID (SWA's short-lived identity token) from the SWA Agent, saves it to a file, and swaps in a new one before expiry. The Anthropic SDK reads the file named by `ANTHROPIC_IDENTITY_TOKEN_FILE`.

Lock that file down so only the assistant can read it. Any process with read access can call the Claude API as the workload.

The other route is a token provider, a function that fetches the JWT-SVID in code. It requires a third-party SPIFFE library and isn't available in every language.